**Can I rely on element references everywhere?**

*I'm designing an executor for Claude Sonnet 5.5 with the browser use tool. Could I support only element references like `ref_3` and skip coordinate clicking altogether?*

That design would leave gaps. In the browser use tool (`browser_toolset_20260801`), element references, the identifiers that point at elements in a page's structure, are best-effort. Highly dynamic pages might not expose stable ones. The typical cases are virtualized lists, canvas-rendered interfaces, and pages that re-render on scroll.

On such pages, Claude Sonnet 5.5, like the other supported models, falls back to screenshots and coordinate clicks. An executor that handles both routes keeps working there. When a reference has gone stale, return an error result with `is_error: true` and specific text, for example telling Claude to re-read the page for fresh references.